**Q: My manager wants to postpone the sandbox work because production shows zero errors. What do I tell her?**

Tell her that a success today says nothing about a restricted call's future. For `limited` cloud sandboxes in Claude Managed Agents (beta, header `managed-agents-2026-04-01`), only the errors marked "already fails" apply before December 14, 2026. The rest reach sandboxes in stages from that date. Suppose sandbox code creates a session with your own organization's key: it can work now, yet it's a listed call whose error is 400. Since the rollout is staged, a call that still succeeds after December 14, 2026 isn't cleared either. Move every listed Claude API call out of the sandbox even while it works.